**Inspecting an agent's MCP server tools with Terraform**

To see how a Claude Managed Agents agent is configured for the tools of an MCP server, a Terraform user can read three values. The server's name comes as a String in `mcp_server_name`, the resolved defaults come as nested attributes in `default_config`, and an attributes list comes in `configs`.

```
tools.mcp_toolset.mcp_server_name
tools.mcp_toolset.default_config
tools.mcp_toolset.configs
```

All three are read-only, and together they make up `tools.mcp_toolset`, the MCP toolset entry of the `anthropic_beta_agent` data source in the Anthropic Terraform provider (public beta).